A skill that stayed disabled with no error message could, in older releases of the Claude Agent SDK for Python, be traced to a leading space or `/` in its name, because the resulting rule never matched anything. Version 0.2.129 turned that silent failure into an explicit one. The rejected forms were names holding surrogate code points, control characters, commas, parentheses, the wildcards `*` and `:*`, surrounding whitespace or an initial `/`. This breaking change applied to the names in `ClaudeAgentOptions.skills`, and the exception was `ValueError`, raised when connecting.

```python
# Leading whitespace: ValueError on connect as of 0.2.129
options = ClaudeAgentOptions(skills=[" my-skill"])
```